A prompt that asks Claude for an exercise routine saved to Apple Notes should cover three things: what the user is working on, any limitations or goals, and the format that would help them follow through. It can also name the note to create, as in "Save this to my Notes app as 'Knee Strengthening Routine'". Saving requires the "Read and Write Apple Notes" desktop extension in the Claude desktop app on a Mac, and the routine does not replace medical advice.